Anthropic's upgrade ladder is a comparison of successive Claude models on a subset of the SWE-bench Pro coding benchmark. Each model on it ran at its shipped default settings and was counted over the same 478 problems. Run counts differ by model. Claude Opus 5, Claude Opus 5.5, Claude Sonnet 5 and Claude Sonnet 5.5 have two runs each, Claude Fable 5 pools three runs from August 26, 2026, and every other model has one. Scores on this subset are not comparable to the public SWE-bench Pro leaderboard.